**Protecting the owner's sending domain**

Large numbers of bounced emails can harm a business's sending domain for months, and the harm extends to the mail the owner sends to actual customers. That warning, given in Anthropic's small-business plugin, explains why contacts labeled "inferred" get special handling when outreach is queued: Claude calls them out separately and does not send to them without doing so. The rule is one of the send-approval gates in the outreach-composer skill.